Suppose a team's skill gives a review rule only through the sample `ps | grep api`. Once the skill is included in the root `REVIEW.md`, the review reads the pipe as ¦ and the surrounding backticks as ˋ, so the sample no longer shows the characters the author typed. The fix is to describe the rule in plain words as well, for example by saying that `ps` output is piped into `grep`. This practice applies to any `SKILL.md` that Claude Code's Code Review includes, wherever a rule hinges on backticks, brackets, pipes or `@`.